Two volunteers maintain a community garden's PHP plot-planning site and disagree about how to wrap its Claude calls. One wants a five-line anonymous function, and the other wants a named class. The Anthropic PHP SDK lets each have their way through middleware, which is code that runs around every HTTP request the client sends.

The `middleware` request option accepts a plain callable that takes the request and `$next`, the closure that runs the rest of the chain and sends the request. It also accepts an instance of a class that implements `Anthropic\Middleware`, whose `handle()` method has that same signature.

```php
use Anthropic\Middleware;
use Psr\Http\Message\RequestInterface;
use Psr\Http\Message\ResponseInterface;

$asCallable = fn (RequestInterface $request, \Closure $next): ResponseInterface
    => $next($request->withHeader('x-site', 'garden'));

final class PlotTag implements Middleware
{
    public function handle(RequestInterface $request, \Closure $next): ResponseInterface
    {
        return $next($request->withHeader('x-feature', 'plots'));
    }
}

$client = new Client(requestOptions: ['middleware' => [$asCallable, new PlotTag()]]);
```